**Worked example: an ideal car insurance chat with Claude**

Planning a Claude support chatbot starts with an outline of the ideal customer interaction, which sets out how and when a customer deals with Claude and helps determine what the solution technically requires. The outline below is for car insurance support.

1. The customer opens the chat. Claude greets them warmly and starts the conversation.
2. The customer asks about insuring a new electric car. Claude supplies relevant information on electric vehicle coverage.
3. The customer asks about needs unique to electric vehicle insurance. Claude gives accurate, informative answers with links to its sources.
4. The customer asks something unrelated to insurance or cars. Claude explains that it does not discuss unrelated topics and steers back to car insurance.
5. The customer shows interest in a quote. Claude asks a set of questions to determine eligibility and the appropriate quote, adjusting them to the answers. It then sends a request to use the quote generation API tool, passing along the information it collected. When the tool's response arrives, Claude turns it into a natural reply and presents the quote.
6. The customer has follow-up questions. Claude answers them, guides the customer to the next steps in the insurance process, and closes the conversation.

These turns sort into four key tasks: greeting and general guidance, product information, conversation management, and quote generation.

When you draft the equivalent for your own business, consider filling in real dialogue for each turn. Seeing actual sentences shows how long Claude's replies should be, how detailed, and in what tone.